One call to Claude can show up as a pair of same-named spans because the Anthropic SDK and the Claude API each emit a span for it, and comparing span kind or `service.name` reveals which is which. A second library that instruments the Anthropic SDK is a different cause, and the answer then is to switch off one of the two tracers. To silence the SDK's own spans on a Python client, pass `False` for the `open_telemetry` option:

```python
from anthropic import Anthropic

client = Anthropic(open_telemetry=False)
```